**Q: What does my firewall team need to open for Claude for Microsoft 365 when it's managed from the Enterprise Admin Console? We use SSO and IP allowlisting.**

The network must allow the add-in's third-party platform domains, plus these:

```text
claude.ai
assets-proxy.anthropic.com
api.anthropic.com
hcaptcha.com
*.hcaptcha.com
challenges.cloudflare.com
```

Since you use single sign-on, allow two more:

```text
api.workos.com
sso.claude.com
```

Those last two are required only with single sign-on. IP allowlisting for Claude is a separate check: the allowlist must include the public IP addresses that your members connect from. Settle all of this before you turn on "Allow sign-in from the Claude add-in" for Excel, PowerPoint, Word, and Outlook.